While reading through the files of Anthropic's enterprise-search plugin, a newly hired IT administrator finds one skill that nobody on the team ever calls by name, and he wonders what it is for. It is search-strategy, and two fields in its frontmatter, the metadata block at the top of its SKILL.md file, explain why:

```
name: search-strategy
user-invocable: false
```

The `user-invocable: false` line marks it as a skill that users do not invoke themselves. The skill calls itself "The core intelligence behind enterprise search." It takes a single natural language question, such as "What did we decide about the API migration timeline?", and turns it into parallel searches written separately for each connected source. It then produces results that are ranked and deduplicated, and synthesizes them into one coherent answer.